Late on a Friday, an Android developer named Hiro finishes a bug fix. He has already connected Revyl to Claude and has used it to look at a live cloud device, so he wonders whether he can also compile the app and run his tests from the same chat.

He can't do that through the plugin. Revyl's Claude marketplace listing states, "Building apps and running tests stay in the Revyl CLI." The CLI is Revyl's command-line tool, and those two jobs belong there.

Hiro's work is therefore split across two places. He builds the app and runs the tests with the Revyl CLI. In Claude, the Revyl plugin handles the rest of what it offers: listing his organization's apps and their latest builds, checking which device sessions are running, starting a cloud device when he asks, taking screenshots to check his change, and stopping the device.